The assistant that answers bin-collection questions for a town council is configured inside a Python setup script, with its prompt buried in a long string. Two staff members edit it by hand, and each worries about overwriting the other.

On Claude Managed Agents, the preferred home for anything a human maintains is version-controlled files. That covers agents, the persisted and versioned configurations holding model, system prompt and tools, and also environments, the templates for provisioning the container where tools execute. The team defines both as files and syncs them with the `ant` CLI, by hand or from CI:

```
ant apply
```

The SDK's `agents.create()` call is the in-code equivalent. It remains the right choice when software has to provision agents programmatically. Here people edit the configuration, so files and `ant apply` fit better.